**My custom tool produces charts and reports. Can I hand those back to a Managed Agents session on Amazon Bedrock, or only text?**

You can return both. With the beta Send Events endpoint, the optional `content` array of a `user.custom_tool_result` event accepts text blocks, image blocks, document blocks and web search result blocks.

An image block's `source` can be base64 data, a URL (`type: "url"` plus `url`), or a file (`type: "file"` plus the `file_id` of a previously uploaded file). A document block's `source` has those three options and also plain text. Document blocks take an optional `title` and an optional `context` for the model.

```json
{
  "type": "user.custom_tool_result",
  "custom_tool_use_id": "<agent.custom_tool_use event id>",
  "content": [
    {"type": "image", "source": {"type": "url", "url": "https://example.com/chart.png"}},
    {"type": "document", "title": "Report", "source": {"type": "file", "file_id": "<file id>"}}
  ]
}
```